**Signing out of Claude for M365: what gets revoked**

Signing out of the Claude for M365 add-in sends Anthropic a request to revoke the Claude account sign-in held by that task pane, so the sign-in can no longer be used to get new access tokens. This covers a sign-in to an organization that manages the add-in from the Enterprise Admin Console as well. The request is sent a single time, and the add-in makes no second attempt if it fails. An Office app that has its own storage and its own separate Claude sign-in is unaffected, and that sign-in is not revoked.